"Explain unfamiliar code", from the Claude Code prompt library, requests an explanation delivered as an HTML page with a diagram and opened in the browser:

```text
explain what src/scheduler/queue.ts does and how data flows through it. write it up as an HTML page with a diagram, then open it in my browser
```

"Ask the codebase a product question" suits people who aren't engineers. It states the asker's role, then follows one user action through the system:

```text
I am a PM. walk me through what happens when a user clicks Export to PDF, from the UI down to the result
```